**Why can't I see which person's seat Claude Tag charged?**

*People keep tagging Claude in our Slack channels, and I assumed it came out of their Claude seats. I can't find a per-person list in claude.ai, though.*

No seat is charged for that work. When Claude Tag works in a channel, the cost goes to your organization's usage balance, whoever asked for it. Slack users can even work with Claude in channels without holding a Claude seat.

Reporting in claude.ai is organized by channel, so you see what each channel spent and there is no per-user view. Look at `claude.ai/admin-settings/usage/claude-tag` for the breakdown. If you need channel spend attributed to individual Slack users, that comes from the Analytics API, for organizations on a Claude Enterprise plan.